**We extract fields from a very large number of invoices and validate each result against our ledger. Which Claude model do we pilot?**

Try Claude Haiku 5.5 first. Your job meets both conditions for it: high volume, and outputs that you can check. Among the newest models that Anthropic measured, the order from lowest to highest cost and capability is Claude Haiku 5.5, Claude Sonnet 5.5, Claude Opus 5.5, and Claude Fable 5.2, the frontier model. Let the ledger check tell you whether the pilot passes. If quality isn't good enough and you haven't lowered effort, try Claude Sonnet 5.5 at its default effort, and compare the two on cost per completed task.